Receptionists at a veterinary clinic use a scheduling assistant, written in C#, that books rooms and looks up records. Its developer guesses with a timer when a pending action has been dropped, and the guesses are often wrong.

Claude Managed Agents (beta, header `managed-agents-2026-04-01`) makes the timer unnecessary in sessions with async tools, where the agent's scripts make the tool calls. When the server closes a call, it writes a result flagged as an error. The field is `is_error`, set to `true`; C# and Go name it `IsError`, and Java and PHP name it `isError`.

The assistant should watch three event types. A closed call to a custom tool, such as the room booking, produces `user.custom_tool_result`. A closed MCP tool call produces `agent.mcp_tool_result`, and a closed built-in tool call produces `agent.tool_result`.